# Troubleshooting: Claude for M365 asks for a Claude sign-in at every launch

**Symptom.** The Claude for M365 add-in prompts for a Claude account sign-in each time the user opens the add-in or the browser.

**Probable explanation.** The add-in saves the sign-in in browser storage on the device, and the browser or device is probably not keeping that storage. Five causes are worth checking.

| Cause | Where it applies | Likely effect |
| - | - | - |
| A setting or policy blocks third-party cookies or site data | Office on the web | The add-in cannot save the sign-in |
| The browser is Safari | Office on the web | The sign-in is dropped whenever Safari quits |
| The window is private | Office on the web | Closing the window removes the sign-in |
| A setting or policy clears site data or uses temporary profiles | The browser | The sign-in is removed each time the browser closes |
| A virtual desktop discards the user profile, or cleanup deletes Office's add-in storage | Desktop | The sign-in is removed |

Blocking third-party data matters because browsers treat the add-in's storage as third-party in Office on the web. Safari appears in the list because it keeps an embedded site's storage only until it quits.

**Fix for Office on the web.** Open Office in a normal window, not a private one, in a browser other than Safari. The browser profile must keep site data and must allow it for embedded sites.

**What to inspect on desktop.** Find out whether the user works in a virtual desktop that does not keep the user profile, and whether any cleanup deletes the storage that Office holds for add-ins.